**`envOptions.toBuilder()` versus `envOptions.traces().toBuilder()`**

*Reviewing a pull request:* This Anthropic Java SDK tracing code calls `OpenTelemetryOptions.fromEnv()` and then `toBuilder()` twice. Why not just once?

Because the OpenTelemetry options have two layers. `OpenTelemetryOptions.fromEnv()` gives you a starting point that keeps the options `fromEnv()` read, so your custom changes are made on top of them. With that result stored in `envOptions`, `envOptions.toBuilder()` edits top-level options such as the tracer provider. `envOptions.traces().toBuilder()` edits the nested trace options, such as the content mode, and the built result goes back in through `.traces(...)`.

```java
var envOptions = OpenTelemetryOptions.fromEnv();
var options = envOptions.toBuilder()
    .tracerProvider(tracerProvider)
    .traces(envOptions.traces().toBuilder()
        .contentMode(OpenTelemetryContentMode.CONTENT)
        .build())
    .build();
```

Pass `options` to `.openTelemetry(...)` on the client builder.